**Q: Can a conversation that's already on a message thread pick up the async wait tool partway through? We left it out at the start.**

Not on that thread. With message threads (a Messages API beta), only the create request, the one with `"thread": {"type": "create"}`, carries `tools`. A continue request must leave `tools` out, and including it, even as `null`, returns a 400. The wait tool that async tools use therefore has to be declared when the thread is created. In Python:

```python
reply = client.beta.messages.create(
    model="claude-opus-5-6", max_tokens=16000,
    tools=tools,  # your tool list, with the wait tool in it
    messages=history,
    thread={"type": "create"},
    betas=["message-threads-2026-08-12"],
)
```

For your current conversation, send the full history from your own copy in a new create request that declares the wait tool.